**Inspecting part of the screen at full resolution**

Small text and dense UI may be illegible in a downscaled full screenshot. Claude can request just one rectangle of the display by sending four numbers, the top-left corner followed by the bottom-right corner:

```json
{ "region": [100, 200, 400, 350] }
```

Your application responds with that rectangle alone, captured at full resolution, fitted inside the dimensions it normally uses for screenshots and with its aspect ratio unchanged. The action that takes this `region` input is `zoom`, part of the computer use toolset `computer_toolset_20260801` on the Claude API.